A Claude button is a branded link that an application using Claude Platform OAuth shows to its users. It comes in two uses: signing in with Claude, and Linked billing. For each use, Anthropic sets out the words, HTML, CSS, colors, sizes and logo, and the two buttons have the same design. Claude Platform OAuth is in beta, so its endpoints, parameters and behavior can change, and it might not be suitable for production use.